**No pause in a text adventure**

Players of a story-driven text game hit an awkward wait every so often, because the game stops to summarize the plot before answering. The developer wants the narrator to keep replying while the summary gets written.

Background compaction, also called async compaction, fits: the summary request runs alongside the conversation, and the resulting block replaces the older messages once it arrives. It's a beta feature of Claude's Messages API, offered on select models, and it needs the beta header `compact-2026-09-04`. In the Python SDK the header goes in `betas`. This call uses Claude Opus 5.6 on the Claude API:

```python
pending = executor.submit(
    client.beta.messages.create,
    model="claude-opus-5-6",
    max_tokens=16000,
    system=SYSTEM,
    betas=["compact-2026-09-04"],
    messages=history.copy(),
    compaction={"type": "summarize"},
)
```

Here `executor` is a `ThreadPoolExecutor`, `client` is `anthropic.Anthropic()`, `SYSTEM` is the game's system prompt, and `history` is its message list.